Fetching a web page is possible for a Skill in Claude Code, where it can use the network as freely as any other program on the user's computer. Move that Skill to the Claude API and the fetch is no longer available, nor is any call to an external API. The cause is the no-network-access constraint that the Claude API places on Agent Skills, Claude's modular packages of instructions, scripts and templates.